**Limiting what Claude Desktop stores on disk to the organization ID and restrictions**

An administrator who wants Claude Desktop to hold just two kinds of configuration on disk, the organization's ID and its restrictions, has had a setting for that since release v2.7032.0 of 2026-09-22. The Claude admin console is the only place to set it, so it isn't deployed by device management or a JSON file. Its name is `disableLocalConfigCache`.